Under a minute is the target that the XMemo listing in the Claude marketplace sets for getting a newcomer from installation to a first useful result. The occasions it names include a fresh install or connection, a user who is new to XMemo, and questions about what XMemo can do or how to begin. These are handled by the plugin's `get-started` skill.